Every row in a home-renovation planner's usage export has blank session and deployment columns. The developer, whose company uses Claude Platform on AWS, has spent an afternoon hunting for a bug in his CSV writer.

His writer is fine. On Claude Platform on AWS, the beta Usage and Cost Analytics API (`/v1/organizations/analytics/usage` and `/v1/organizations/analytics/cost`) returns `null` for seven dimensions, whichever row he reads. A dimension is a field in a row's `group` object that describes how usage or cost was broken down.

Four of the seven belong to Claude Managed Agents: `agent_id`, `environment_id`, `deployment_id`, and `session_id`. The remaining three are `user_profile_id`, `claude_tag_category`, and `claude_tag_user_id`.

Since these fields hold no values on that platform, a per-session or per-deployment breakdown can't be built from them there. He removes those columns from the export and lets the parser accept `null` in each of the seven fields.